After updating Claude Code, Ben, a freelance developer on the Pro plan, noticed two things he hadn't changed. His model was no longer Sonnet 4.5, and the list of past sessions showed different text from the opening questions he used to recognize them by.

Both came from Claude Code 2.1.69 (March 5, 2026). That release automatically migrated Sonnet 4.5 users on Pro, Max and Team Premium to Sonnet 4.6, which explains the new model without any action on his part.

It also changed the `/resume` picker, the list of sessions he can return to. The picker began showing each session's most recent prompt instead of its first one, and this also resolved some titles appearing as `(session)`. To find an earlier conversation, Ben types `/resume` and looks for the last thing he asked in it.